An algebra teacher needs a graph whose tick marks sit on the lines, whose labels don't collide, and whose size on paper is right. For figures that must be exact, `rendering/claude-artifact.md` in the `k12-lesson-plan-creation` skill of Anthropic's anthropics/k12-teacher-skills repository has Claude write and run a short Python script each time instead of drawing by hand in HTML.

If the sandbox has matplotlib, Claude uses it, since it lays out axes, ticks, labels and charts and writes both formats:

```python
fig.savefig("figure.svg")
fig.savefig("figure.png")
```

Without matplotlib, Claude writes plain SVG from the standard library. The figure is sized in inches, through `figsize` or at 96 px per inch in SVG, so that it prints at true size. Claude draws a figure once and reuses it wherever it appears in the lesson.